Supplying a certificate authority (CA) and leaving the rest to the installer seemed enough to a developer at a crane rental firm who was linking Claude to a fleet availability tool. A colleague asked two questions before approving the plan.

First, must the CA key stay out of the deployment? Second, does the team deploy with `kubectl apply` or Kustomize?

For an MCP tunnel in Claude Enterprise, a yes to either one rules out the "your own CA" option and requires "your own server certificate". Under "your own CA" the key is in the deployment, whereas with your own server certificate it is in your own certificate system.

The firm builds its manifests with Kustomize, so the plan changed. The developer now creates the CA, has an Owner add it in claude.ai, and issues, checks and renews the server certificate for the tunnel stack's proxy.